Turning a mono raw PCM capture from a Zoom Video SDK session on Windows into a WAV file takes a single command. It declares the input as signed 16-bit little-endian audio at 32000 Hz with one channel, then names `audio.pcm` as input and `output.wav` as output. The Zoom plugin's Raw Audio Capture example, in Anthropic's knowledge-work-plugins repository, uses FFmpeg for the conversion:

```cmd
ffmpeg -f s16le -ar 32000 -ac 1 -i audio.pcm output.wav
```